Close Day 1, or T+1, is the first business day after month-end in the checklist of the `close-management` skill in Anthropic's finance plugin. Its eight tasks are to confirm that all sub-ledger modules have completed period-end processing, run accounts payable (AP) accruals for goods and services received but not invoiced, post payroll entries and a payroll accrual (if the pay period straddles month-end), record cash receipts and disbursements through month-end, post intercompany transactions and confirm them with counterparties, complete the bank reconciliation with the final bank statement, run fixed asset depreciation, and post prepaid expense amortization.